**Readiness checklist for a team adopting Claude for Foundation Models**

Before a Swift team schedules work on Claude for Foundation Models, the package that exposes Claude through Apple's Foundation Models framework, a lead can confirm each item below.

**Toolchain and targets**

- Developers have Xcode 27, which is in beta.
- The app runs on iOS 27, macOS 27, visionOS 27 or watchOS 27. All four are in beta, and they are the releases in which the Foundation Models framework supports server-side language models.

**Tolerance for change**

- The schedule allows for code updates. The package has beta status on the Claude API and is built against the server-side language model API that arrived with the OS 27 betas, so its APIs might change while the beta lasts.

**Credentials during development**

- Anyone working in the Simulator has an API key, because App Attest does not function there.
- That key is a Developer API key scoped to a single workspace and created in the Claude Console at `https://platform.claude.com/`. It is the requirement for developing without App Attest.

**Credentials for release**

- The team has picked one of two shipping paths: App Attest, which needs no back end, or a proxy running on the team's own back end. The `auth:` parameter of `ClaudeLanguageModel` selects the mode, with `.appAttest` for the first path and `.proxied` for the second.
- If App Attest is the choice, the team has read Anthropic's guidance on models and data retention before settling on a model.

**Payment**

- The organization has either a credit balance available or an active billing method. Claude usage through the package is charged to the developer's Anthropic account at standard API pricing.